Mei's desktop application already relies on the operating system's library for secure connections, and she wants its calls to Claude to go the same way. Anthropic's Rust SDK, the `anthropic` crate (public beta), defaults to the `rustls` Cargo feature, which gives the default HTTP client TLS through rustls with aws-lc-rs as its crypto provider. Two features are alternatives to it. `native-tls` works like `rustls` but uses the system's TLS library, which is what Mei wants:

```sh
cargo add anthropic --no-default-features --features native-tls,log
```

That command also leaves out the default `managed-agents` feature, so she adds it to the list if she needs it. A colleague who prefers rustls with a different crypto provider picks `rustls-no-provider`, and his program installs the provider. Separately, the `http2` feature adds HTTP/2 where the server supports it.